**Where do I look to track how the EU AI Act is being implemented, and which countries were moving fastest?**

The AI Governance Currency Watch, a reference file in the ai-governance-legal plugin of Anthropic's anthropics/claude-for-legal repository, gives two places to check. For implementing acts, it says to look on EUR-Lex for the latest Commission implementing regulations on conformity assessment, standards and the AI Office. For national transposition, it named Germany, France, the Netherlands and Ireland as the most active as of May 2026, and it says to check the sites of national DPAs (data protection authorities). The file was last verified on 2026-05-10 and treats itself as stale after 90 days.